**A large-format editor shows up in the chat anyway**

Ingrid's whiteboard app was designed only for big spaces, and she told Claude so. One customer sends a screenshot of the whiteboard sitting among the chat messages.

Her MCP App's view, one rendered instance of its UI, declares its modes in the second argument of the MCP Apps SDK's `App` constructor:

```ts
const app = new App(
  { name: "example-app", version: "1.0.0" },
  { availableDisplayModes: ["fullscreen"] }
);
```

Where the conversation has Claude's side panel, a card appears in place of such a view. In an organization without the side panel, a view that lists `fullscreen` but not `inline` appears in the conversation instead, which matches the customer's screenshot.

Ingrid keeps the app working without the side panel and keeps her own full-screen button, which requests `fullscreen` from a click or key press.